`Permission to use {tool_name} has been denied.` is the content of the error tool result that an agent receives in Claude Managed Agents (beta) when the `auto` permission policy blocks a call as high-risk. The result has `is_error` set to `true` (`isError` in Java and PHP, `IsError` in C# and Go). The denial does not end the session, which keeps running, and your client has no means of overriding it.